**Reading `usage.iterations` after a server-side fallback**

In a Claude API response, `usage.iterations` shows the attempts behind a request that used server-side fallback, the beta that retries a refusal on another model. Every model that ran is listed there, in the order in which it ran. For the reason behind each refusal, look elsewhere in the response: the `fallback` blocks give the category of each one. A turn that sticky routing sent straight to the fallback model has no `fallback` block, because no model declined.